**A user is stuck: every message in their thread gets rejected over mismatched thinking. How do I get Claude answering again?**

Tell the Claude API to discard the bad blocks. With the beta header `thinking-binding-controls-2026-08-01`, set `thinking.block_binding.prefix_mismatch_behavior` to `"drop_block"`. Thinking blocks that fail the prefix check (the test, on preserved thinking models such as Claude Sonnet 5.6, that `system`, `tools`, and earlier messages are unchanged) get dropped, and the request succeeds.

Three cautions apply. You aren't billed for the dropped blocks, but dropping them can still cost more. The value affects only the request it's sent on, so include it on that conversation's later requests as well. And keep it to the conversation you're recovering: sending it across all conversations to hide errors is the wrong use.